The review-reputation skill in Anthropic's Small Business plugin handles a mixed review, one containing both praise and a complaint, with the rule "Answer both halves honestly." Its good example does this: "Thanks for the kind words about the install. You're right about the scheduling — we double-booked that Thursday and you paid for it. We've moved to same-day confirmation calls since. — Ray". The skill notes that owners tend to address only the compliment, which reads as ducking the complaint.